Enabling capabilities in the Wix dashboard is one example of a manual step that may remain after Claude builds a feature for a Wix CLI app. Any steps of that kind are reported when each task ends. Registering extensions, validating TypeScript and checking the build, by contrast, happen automatically. This split between automatic handling and surfaced manual work is how the Wix plugin in the Claude marketplace operates.